An Amazon S3 bucket works for organizations that reach Claude through Claude Platform or through Claude Platform on AWS. A Google Cloud Storage bucket works for those on Claude Platform or on Claude Models on Google Cloud (Anthropic managed). These pairings define the providers supported for customer-owned storage in Enterprise Frontier Safeguards, Anthropic's beta Zero Data Retention offering, so identify the place where you use Claude before creating the bucket.